A session failing with `mcp_authentication_failed_error`, together with a `vault_credential.refresh_failed` delivery to any registered webhook, is what follows when Anthropic can no longer refresh the Sentry token in the Sentry autofix quickstart for Claude Managed Agents. The refresh breaks if the grant is revoked in Sentry, if the underlying Sentry session lapses, or if Sentry turns down the refresh token. Recovery means signing in again so that the old vault credential is archived and a fresh one is saved, which is done with `npm run sentry-login`.